An agent that sorts field recordings for a birdsong-identification app currently uses `claude-haiku-4-5-20251001`, with its commands running on the developer's own workstation. She plans to try `claude-opus-5-6` and has two questions: will her setup still be supported, and will the newer model drop the pre-release label?

Support stays, and so does the label. Her setup uses the prebuilt self-hosted workers of Claude Managed Agents, processes that claim sessions and run tool calls on your own host. The Managed Agents API lists support for all models, on the Claude API and on Claude Platform on AWS, and both of her model IDs are among the supported ones.

Beta status belongs to the feature and is independent of the model: prebuilt self-hosted workers are in beta on every model. Whichever model she picks, her requests still need the `managed-agents-2026-04-01` beta header.